**Five misconceptions about the tool search tool in the Claude API**

The tool search tool, available on Claude 4.5 and later models, lets Claude discover tool definitions on demand. A deferred tool is one marked `defer_loading: true`, which keeps it from loading up front.

**"Deferred tools can be left out of the request."** They cannot. Each definition, deferred or not, belongs in the `tools` array. The flag decides what Claude sees at first, not what the application sends.

**"For the largest saving, defer everything."** One tool at minimum has to stay non-deferred, and normally that is the tool search tool itself.

**"Claude can see all the definitions anyway, since they were sent."** When the request begins, Claude's context holds the search tool and the non-deferred tools, and none of the deferred ones. Claude searches once it needs more, then picks from what was discovered.

**"A server-side tool runs the tools it finds."** Anthropic runs the search and nothing beyond it. When `claude-opus-5-6` is asked for the weather in San Francisco and discovers a deferred `get_weather` tool, the response ends with `stop_reason: "tool_use"`. The application executes `get_weather` and returns a `tool_result`.

**"Anthropic must keep my catalog in order to search it, and there is no alternative."** The definitions in the request are searched in memory for that call, and nothing is stored after the response. The feature is eligible for zero data retention (ZDR), with restrictions that apply to Covered Models. Server-side search is also optional: a developer can implement a custom tool search on the client instead.